**Q: We already run an OpenTelemetry collector. Which Claude Desktop on 3P settings get Code session data into it?**

Four keys do this: `otlpEndpoint`, `otlpProtocol`, `otlpHeaders` and `otlpResourceAttributes`. Together they route Claude Code's OpenTelemetry metrics and logs from Code sessions to your own collector. All four are always-applied keys in Claude Desktop on 3P, which means the app passes them directly to the Claude Code process as environment variables or launch options on every Code session. Users can't override them in their own Claude Code settings, and a separately deployed `managed-settings.json` can't either. Telemetry sent to Anthropic is governed by different keys, `disableEssentialTelemetry` and `disableNonessentialTelemetry`.